Picking a tracer provider and turning on content recording fit into one constructor call in the Anthropic Python SDK, as long as each setting is at the right depth. The OpenTelemetry provider goes in the outer dict. The recording setting goes one level down, in an inner dict.

```python
from anthropic import Anthropic
from opentelemetry.sdk.trace import TracerProvider

provider = TracerProvider()
options = {
    "tracer_provider": provider,
    "traces": {"content_mode": "content"},
}
client = Anthropic(open_telemetry=options)
```

So the path to the recording setting is `open_telemetry`, then `traces`, then `content_mode`, with the value `"content"`.